**Q: I saw a Prisma plugin in the Claude plugin marketplace. What is it for?**

The Prisma plugin is an MCP integration for working with Postgres databases from Claude Code. An MCP integration connects Claude Code to MCP servers, which here give it access to Prisma's database functions. The marketplace listing names four areas that the plugin covers: Postgres database management, schema migrations, SQL queries and connection string management. A schema migration is a change to a database's structure, such as adding a table, and a connection string is the value that an application uses to reach a database. The listing describes the plugin as bringing natural language database management to Claude Code, meaning that database work is requested in ordinary sentences.